**Our backend is fully event-driven. Which webhook fires when a Managed Agents workflow run ends?**

None does. In Claude Managed Agents (beta), a workflow run is one execution of a dynamic workflow that the session's agent writes to spread work across agent threads. Its `workflow_run.*` events have no webhooks, including `workflow_run.status_ended`, which is always a run's last status event.

There are two ways to receive them. You can read the stream of the session's primary thread, where the events appear, or you can list the session's events, which returns them too. For your backend, that means a worker that keeps the stream open or lists events periodically. Match events on `workflow_run_id` (it starts with `wrun_`), and check the `type` of `result` on `workflow_run.status_ended`: `completed`, `error` or `stopped`.